A code-review bot runs in an isolated pod for each software team that subscribes. To fetch a credential, the pod calls the vendor's back end with a customer name in the request body, and the back end returns whichever token matches. Any pod could type another team's name.

Linked billing in Claude Platform OAuth, a Beta Service, gives each linked customer an OAuth access token that bills that customer, and anyone holding the token can bill them until it expires. Its sandbox rules exclude this lookup design. The back end must work out which customer a sandbox serves from the sandbox's own identity, such as its pod identity, and never from a value that the sandbox sends. Having identified the customer, it sends that customer's access token and no other. The customer name in the request body should play no part in the choice.